**Q: Didn't the claude-api skill start out in Claude Code, before the partner tools had it?**

Yes, that order is right. Claude Code was the first home of the claude-api skill, which Anthropic introduced there in March. The bundling by CodeRabbit, JetBrains, Resolve AI, and Warp came afterward, and Anthropic described that later step as putting the skill into more of the tools developers already use. The skill gives Claude detailed knowledge for writing Claude API code, such as agent patterns, parameter changes between model generations, and when to use prompt caching.